**Token counting, 1M context windows and other features on all five platforms**

Token counting, 1M context windows, Messages, streaming, tool use, PDF input, citations, search results content blocks, adaptive thinking and effort, extended thinking, and the client-implemented bash, text editor and memory tools are all generally available on the Claude API, Claude Platform on AWS, Amazon Bedrock, Vertex AI and Microsoft Foundry. Bedrock adds a caveat: it serves Claude Fable 5.2, Claude Mythos 5.2, Claude Opus 5.6 and Claude Sonnet 5.6 on the `bedrock-runtime` endpoint only, where that endpoint's limits apply. Token counting there is unconfirmed for Fable 5.2 and Mythos 5.2.